Halfway through a train ride, Kofi, a wedding photographer, remembers that the price list on his tinydot site is out of date. His Mac, with the tinydot folder on it, is back at the studio, and all he has is Claude on his phone.

The Tinydot plugin for Claude has a skill for this case, called tinydot-sites. It is used when a person works on their tinydot sites and the tinydot folder is not on the computer at hand. The plugin names Claude on the web, Claude on a phone and Cowork as such settings. Since there is no local folder to work from, tinydot-sites makes and changes sites through the tinydot connector, which connects to mcp.tinydot.com. Kofi's phone meets that condition, so the price list change goes through the connector.